**One policy for engineers who work from a browser**

Rafael administers Claude Code for a logistics company. More engineers now start tasks at claude.ai/code, on machines he never configured, and he needs the company's rules to follow them there.

Server-managed settings fit this need. These are an organization's settings held on Anthropic's servers, and a Claude Code cloud session fetches them when it starts. They don't depend on what the repository contains or what is on the engineer's device.

Two cases are excluded:

- Claude Tag sessions.
- Sessions on a self-hosted runner that uses Amazon Bedrock or Google Cloud's Agent Platform.

Rafael checks whether his company uses either before treating the policy as covering everyone. Settings deployed to a device through MDM or managed settings files can't substitute, since they don't reach the cloud environment.